A newsroom developer's pipeline forwards an agent's brief to editors as soon as the agent goes quiet. Since he added a spending limit, editors sometimes receive unfinished work, because his code treats every stop as completion.

With a budget (an enforced spend cap) on a Claude Managed Agents session, two stop reasons end the turn: `end_turn` when the agent finishes and `budget_reached` when the cap fires first. His loop should exit on the `session.status_idle` event and read `ev.stop_reason.type`. In the Python SDK (`anthropic>=0.121.0`), with `session` as the budgeted session:

```python
import anthropic

client = anthropic.Anthropic()
BETAS = ["managed-agents-2026-04-01"]

stop_reason = None
with client.beta.sessions.events.stream(session.id, betas=BETAS) as stream:
    for ev in stream:
        if ev.type == "session.status_idle":
            stop_reason = ev.stop_reason.type
            break
```

On `end_turn` he forwards the brief. On `budget_reached` the session is paused, and raising the cap lets it continue.